# Five mistaken beliefs about plugin content scans

Each belief below concerns the content scan of a plugin version in the Claude Platform Plugins API.

**"The API will tell me whether scanning is enabled."** None of its fields does. Unless you know that scanning is off, handle any result other than `pass` or `warn` as a block. With scanning off, a scan normally blocks nothing and you can go on with the version, but the stored result starts to count if someone turns scanning on later.

**"`reason` always names a problem in my files."** For a scan that is `completed` with `fail`, it gives the main concern. When `status` is `errored`, the `content_scan` object has no `assessment`, and `reason` explains the error, which is not a concern the scan found. Read `status` first.

**"An errored scan with `reason` `null` just needs a retry."** That combination means a compliance configuration, such as customer-managed encryption keys or zero data retention, prevented the scan. No new scan can run while it is in place. Store a new version, which is not scanned and reads `content_scan: null`, and get a new scan after the configuration is gone.

**"The error values are always spelled with underscores."** A request that sends the `ce-plugins-2026-09-01` beta gets hyphens instead, for example `scan-unavailable` for `scan_unavailable`.

**"A blocked build in my release pipeline takes the plugin away from members."** At the stage of a new build the plugin is already pinned, so members keep the served version. Any upload is made as the next build, and later builds can still be uploaded. To recheck the blocked one, a later run skips the upload and starts at **Check the new version's scan** with the ID that was kept. Checking it ends once a later build is promoted.